# Making a managed connector opt-in in Claude Desktop

An administrator can deploy a remote MCP connector that joins nobody's sessions until each person enables it under Connectors in the + menu. Claude Desktop v4.29.0 (2026-10-27) introduced this option. It needs care with a connector that people already use: after the change, anyone who has not switched it on finds it turned off. To get this behavior, put the following line in the server's remote entry under the managed key `managedMcpServers`:

```json
"defaultState": "off"
```